Ten iterations is the default limit on the server-side sampling loop that runs server tools like web search for a Claude Messages API request. Reaching it may end the response before the turn is done. In Python, the application resumes by calling `messages.append({"role": "assistant", "content": response.content})`, with no edits to the content, and sending the request once more, along with any `container` ID the response included. The stop reason that signals this state is `pause_turn`. With Resumable Messages (beta) enabled, the continuation uses a resumption token.